**Q: Idle means done, right?**

Streaming a Claude Managed Agents session with custom tools in TypeScript. I plan to treat any `session.status_idle` event as the end of the turn and close up.

**A:** Not every idle status ends the turn, so inspect `event.stop_reason.type` first. The value `requires_action` means that the session is waiting on your client, and the loop has to keep streaming. Leave only when the stop reason is something else:

```typescript
const stream = await client.beta.sessions.events.stream(session.id);

loop: for await (const event of stream) {
  switch (event.type) {
    case "session.status_idle":
      if (event.stop_reason.type !== "requires_action") {
        break loop;
      }
      break;
  }
}
```

The `loop:` label matters, because a bare `break` inside the `switch` exits the switch and leaves the `for await` running.